**Design note: which traffic splits add Claude API capacity**

A team on the Build usage tier wants more Messages API throughput and is weighing ways to divide its traffic. Limits are expressed as requests (RPM), input tokens (ITPM), and output tokens (OTPM) per minute.

**Splitting by `inference_geo`: no gain.** A request sent with `inference_geo: "us"` and one sent with `inference_geo: "global"` consume one common rate limit pool. The parameter is spelled `inferenceGeo` in the Java and PHP SDKs and `InferenceGeo` in C# and Go.

**Splitting between models in the same row: no gain.** Claude Sonnet 5.6 and Sonnet 5.5 share limits, as do Opus 5.6 and Opus 5.5, Fable 5.1 and Fable 5, and the Opus 4.x group of Opus 4.8, 4.7, 4.6, and 4.5 (the last is deprecated on the Claude API). Limit increases and workspace rate limits are shared inside a row too.

**Splitting across rows: separate limits.** Fable 5.2, Opus 5, Sonnet 5, Sonnet 4.6, Haiku 5.5, and Haiku 4.5 each occupy their own row, so Sonnet 5 traffic does not use up the Sonnet 5.6 and 5.5 allowance.

**Changing rows for more requests.** On Build, Sonnet 5 permits 5,000 RPM, the same as Opus 5, Opus 4.x, Sonnet 4.6, and Haiku 4.5. The Sonnet 5.6/5.5, Opus 5.6/5.5, and Haiku 5.5 rows permit 10,000. On Start the two groups get 1,000 and 4,000, and on Scale 10,000 and 13,000.

**Migration pace.** A ramp limit restricts how fast token usage on a model can grow, and a sharp increase can return 429 errors. Ramp limits are per model, so the plan moves heavy load in stages.